The deploy command for the Enterprise Frontier Safeguards (EFS) S3 storage template creates one CloudFormation stack from the unmodified file that the Claude Console provides:

```bash
aws cloudformation deploy --stack-name anthropic-storage-<RoleDigest value> --region us-east-1 --template-file <this file> --capabilities CAPABILITY_NAMED_IAM --parameter-overrides OrganizationId=... BucketName=... RoleDigest=...
```

After it finishes, the next step is "Test setup" in the Claude Console. Replace `us-east-1` when the Console shows a different region. A bucket located anywhere other than the region entered in the Console does not pass "Test setup".